**Question:** Suppose we pause the Compliance API for a month while we rebuild our integration. Is that allowed, and can we backfill the gap afterward?

**Answer:** Pausing is possible in a standalone Claude Console organization (one with no parent organization) that doesn't have Enterprise Frontier Safeguards. There, an organization admin can turn off the **Compliance API** toggle. Backfilling is not possible. Activity that goes unrecorded while the Compliance API is off can't be recovered later, so your month would leave a permanent gap in the Activity Feed, the API's record of organization activity. Only a few things are still recorded during that time: the toggle change itself and Access Transparency events. If you want a complete record, leave the toggle on while you rebuild.